Claude Platform's default workspace is a permanent part of every organization. Deleting, archiving, and renaming are all unavailable for it. Update Workspace accepts its `wrkspc_` ID but rejects a new name. It is also left out of the count toward the organization's workspace maximum, which is 1,000 by default.